**Pull request description: add a valuation rubric and share it through the Files API**

**What changes.** Our Claude Managed Agents sessions (beta) build discounted cash flow (DCF) models as outcomes, which means a grader scores each workbook against a markdown rubric. This change adds one common rubric and uploads it with the Python SDK.

**How the criteria were drafted.** We had no rubric for valuations. We gave Claude a workbook known to be good, asked it to analyze what makes it good, and rewrote the analysis as criteria. Working from an example this way often gives better results than writing criteria with nothing to start from. The criteria we kept ask for assumptions and methods to be stated or justified.

```python
from pathlib import Path

from anthropic import Anthropic

client = Anthropic()

RUBRIC = """# DCF Model Rubric

## Discount Rate
- WACC is calculated with stated assumptions for cost of equity and cost of debt
- Beta, risk-free rate, and equity risk premium are sourced or justified

## Terminal Value
- Uses either perpetuity growth or exit multiple method (stated which)
"""
Path("/tmp/rubric.md").write_text(RUBRIC)

rubric = client.files.upload(file=Path("/tmp/rubric.md"))
print(f"Uploaded rubric: {rubric.id}")
```

**Why upload.** The `rubric` field of a `user.define_outcome` event is an object with two possible types. With `"type": "text"`, the markdown travels inline in `content`. With `"type": "file"`, a Files API ID goes in `file_id`. Many sessions will use this rubric, and uploading is the option meant for reuse across sessions.

**For reviewers.** The printed `rubric.id` identifies the uploaded file. Callers switch their event's field from `{"type": "text", "content": RUBRIC}` to `{"type": "file", "file_id": rubric.id}`.